**What is the Civitatis plugin in the Claude marketplace actually for?**

Civitatis is a travel plugin listed in the Claude marketplace, and its purpose is to let you search, plan and book things to do on a trip. It covers guided tours, day trips and activities in destinations worldwide. The marketplace listing sums it up in one line: "Search, plan, and book tours and activities worldwide with Civitatis." You add it from its listing with the "Add to Claude" button, and after that you can use it to discover activities for a destination, plan around them and move toward a booking.